**Q: Our admins need the features in a new custom role too. If I set them to "Custom" in Claude Enterprise, they keep their admin rights and gain the extras on top, correct?**

No. Switching an Owner or Admin to the "Custom" role removes their Owner or Admin access. In Claude Enterprise, Owners and Admins get their permissions directly from those roles, while a member set to "Custom" follows the custom roles assigned to their groups.

Leave Owners and Admins out of the migration unless you intend to replace their access with custom role permissions. Custom roles can delegate specific admin access, such as billing or user management, so configure those admin permissions before the switch if that's your goal. When selecting members for a bulk role change, use the Role filter to check who is included.